**Q: I'm new to administering Claude Code. What exactly can a user's mod edit once `allowModsToWriteUserSettings` is on?**

This option of the `sec-default` security mod lets any mod a person has, including one the model wrote into dev-mods, write the user settings file. That file is `settings.json` or `cowork_settings.json` in the config folder as first read, or the file it links to. `keybindings.json` in the same folder opens too. The write can come through `$.fs.write` or the mod's own Write or Edit. Nothing else is lifted: project and local files, a process, command or script that names a settings file, and a write while the model's call on one is not allowed all behave as they do without the option.